**The Tools Behind the slack-search Skill**

The slack-search skill belongs to the partner-built Slack plugin in the GitHub repository anthropics/knowledge-work-plugins. It is a set of written instructions that guide an agent in searching Slack effectively for messages, files, channels and people. Two situations call for it: a user asks to locate messages, conversations, files or people, or the agent has to gather context before answering a question about what's happening in Slack.

The skill names four search tools. Two of them search messages and differ in reach and in the permission they need. `slack_search_public` covers public channels only and does not require user consent. `slack_search_public_and_private` covers all channels, including private channels, direct messages (DMs) and group DMs, and it does require user consent. The other two look up things that are not messages. `slack_search_channels` finds channels by name or description, and `slack_search_users` finds people by name, email or role.

Once relevant messages are found, the skill pairs the search tools with three reading tools for follow-up. When a result is a threaded message, `slack_read_thread` retrieves the full thread context. When the surrounding conversation matters, `slack_read_channel` reads nearby messages, bounded by `oldest` and `latest` timestamps. When a result shows only a user ID, `slack_read_user_profile` identifies who that user is.

The two groups handle people from opposite directions: `slack_search_users` starts from a name, email or role, while `slack_read_user_profile` starts from an ID that has appeared in results.